**Glossary for async tools on the Claude Messages API**

**Async call.** A call to a custom tool that the application answers right away with a `tool_result` whose `status` is `"running"`, then answers again when there is more to say. The tool's definition doesn't change, but the wait tool has to be declared in `tools`.

**First running result.** The initial `"running"` answer to a call. Output doesn't belong in it.

**Late result.** A `tool_result` for the same call that is sent afterward. The API tells Claude its `status`.

**Progress update (async tools).** A late result that the application sends while the work is still running.

**Progress update (thinking).** The same phrase with another meaning. Under the heading "Progress updates between tool calls" on the Thinking docs page, it refers to a note that Claude itself writes, and no tool result from the application is involved. Check which sense applies before acting on advice about either.

**Added text.** Short text that the API inserts into running results and late results. The application neither writes it nor parses it, but it counts toward input tokens. For a late result, the API adds one or two tokens for every line of the application's output.

**Reference.** A short label for each async call, contained in the added text. It exists for Claude alone, and application code never sends it or parses it. It can surface in Claude's responses or thinking, and it isn't evidence that a result is real.

**Call `id`.** The identifier of the tool call, which is a separate value from the reference. A result names its call in `tool_use_id`:

```json
{ "type": "tool_result", "tool_use_id": "toolu_01", "status": "running", "content": "Job 12 started" }
```